**A 14-day window, prorated by use, for some Claude customers**

Within the first 14 days after buying a paid Claude plan, some customers may be able to get money back, and they may find the option for it in their Settings. Use matters here, because any such refund is prorated according to it. Location decides who is covered: this refund is for customers in the United Kingdom (UK) and in the European Economic Area (EEA).